**Worked example: one suggestion from pending to prompt**

This example follows a suggestion through a playground built on the document-critique template of the playground plugin (Anthropic's claude-plugins-official repository), where a reviewer decides on proposed edits to a document.

The suggestion object starts with `id: 1`, `lineRef: "Line 3"`, `targetText: "description: Creates interactive..."`, `category: "clarity"`, `status: "pending"` and an empty `userComment`. Its `suggestion` text reads "The description is too long. Consider shortening." It lives in `state.suggestions`, next to `activeFilter` (initially "all") and `activeSuggestionId` (initially null).

In the right-hand panel, the card shows the line reference, the text and the Approve / Reject / Comment buttons, and the header counts it as pending. The line's CSS class `.doc-line.has-suggestion` draws a 3px solid left border in amber `#bf8700`.

Suppose the reviewer approves it and types "Keep it to one sentence." in the card's textarea. The card now offers Reset and belongs under the Approved tab, one of All / Pending / Approved / Rejected. The `.doc-line.approved` class makes the border green `#1a7f37`. A rejection would have used `.doc-line.rejected`, red `#cf222e` at opacity 0.6. All three classes tint the background with their color at 0.08 alpha.

Until then, with nothing approved and no comments, `updatePrompt()` showed a placeholder. It now produces:

```
Please update [DOCUMENT] with the following changes:

## Approved Improvements

**Line 3:** The description is too long. Consider shortening.
  → User note: Keep it to one sentence.
```

The note line appears only when a comment exists, and the comment is trimmed. A comment on an item that was not approved goes under Additional Feedback, and Rejected items are listed for context only; approved suggestions and comments are what generate the prompt. Pressing the copy button shows "Copied!".